**The `tool_use` stop reason**

`tool_use` is the stop reason on a Claude API response in which Claude asks for tools to be run. The Claude Cookbook tutorial on Programmatic Tool Calling (PTC), published November 24, 2025 and written in Python, shows it in a regular tool calling run with `claude-sonnet-4-6`: the response that requested six `get_custom_budget` lookups stopped with `tool_use`. Later in the same run, the model wrote its analysis of Q3 travel expenses as a single text block with no tool requests, and that response stopped with `end_turn`.